**To move the claude-quickstarts openshell-policy reference to a different NVIDIA OpenShell release, rerunning `scripts/gen-proto.sh` is enough, correct?**

No, there is a step before it. `scripts/gen-proto.sh` builds the Python gRPC client from the protocol definition files kept in `third_party/openshell/`, and those are copies from NVIDIA OpenShell's tag `v0.1.2`. You have to replace them first.

The procedure in the openshell-policy reference in anthropics/claude-quickstarts has two steps:

1. Copy the protocol definition files from the tag of the OpenShell release you want into `managed-agents/self-hosted-sandboxes/openshell-policy/third_party/openshell/`.
2. Run `scripts/gen-proto.sh` again.

The second step regenerates the Python gRPC client in `src/cmapolicy/_proto/` from the files you just copied in.